Yesterday Lena added a rule about image captions to the system prompt of her website-accessibility auditor, and this morning's crawl of a city portal completed without errors. She wonders whether there is any reason to look deeper.

There is. Her agent uses dynamic workflows in Claude Managed Agents (beta), writing a workflow that splits a run into phases and threads. Reading that workflow is worthwhile in three situations:

- after the first run that follows a change to the agent's system prompt
- when a phase is open and no thread gets created
- when results differ from run to run

Hers is the first case. With the work done and no run open, she asks the agent to print the workflow and searches it for the words of her rule. The request is a paid turn, and the printout is the agent's copy, checked against the phase names in `workflow_run.created`.